**Paying extra for cache entries nobody reuses**

A product-search backend sends the Claude API the same instructions followed by freshly retrieved rows. Its `usage` data shows tokens written to cache (`cache_creation_input_tokens`) on each call, but tokens served from cache (`cache_read_input_tokens`) never reach the size of the shared instructions. The write premium is being spent on an ending that will not recur. This pattern points to automatic caching, the top-level `cache_control` field, applied to a prompt with a unique tail. An explicit marker where the shared part ends is the fix.